**`tools` with a single custom entry (Python SDK)**

`tools` is the parameter of `client.beta.agents.create` where a Claude Managed Agents (beta) agent receives its custom tools, which are operations your application runs. Each entry has `"type": "custom"`, a `name`, a `description` and an `input_schema`. The Python call below lists only `get_weather`, so the agent has that one tool and no built-in tools.

```python
agent = client.beta.agents.create(
    name="Weather Agent",
    model="claude-opus-5-6",
    tools=[
        {
            "type": "custom",
            "name": "get_weather",
            "description": "Get current weather for a location",
            "input_schema": {
                "type": "object",
                "properties": {
                    "location": {"type": "string", "description": "City name"},
                },
                "required": ["location"],
            },
        },
    ],
)
```